**Q: Our plugin marketplace lists a few plugins that live in other repos, some on GitLab. Does Claude Desktop install those automatically, or only what's inside the marketplace itself?**

It can install them. In third-party (3P) deployments, Claude Desktop v18.57950.1 (2026-12-08) changed automatic marketplaces in `allowedPluginMarketplaces` to also install plugins that they list from other repositories. Those repositories can be on github.com, gitlab.com, bitbucket.org or the marketplace's own host.

Pinned marketplaces and `url` marketplaces have an extra limit. For those, the change covers only plugins with a full commit SHA in `sha`, so give each external plugin a full SHA if your marketplace is one of those types.